An engineering manager named Tobias wants a record of his team's AI coding sessions in the same place where the company already watches its other AI usage. The team works in Claude Code, and the company's analytics live in PostHog.

The PostHog plugin for Claude Code covers this case. Its listing in the Claude plugin marketplace says that it can "Optionally capture Claude Code sessions to PostHog LLM Analytics." LLM stands for large language model. The capture is optional, so it is a choice for Tobias's team to make. The plugin's other functions include access to analytics, feature flags, experiments, error tracking and insights.

Each developer installs the plugin with `claude plugin install posthog` and authenticates via OAuth using the `/mcp` command. The plugin also includes the `/posthog:llm-analytics` slash command for AI usage tracking.